Full citations and audit trails, from the first hypothesis to the final submission, are what Anthropic says a life sciences team gets while Claude works through problems alongside it. Anthropic makes this claim for its life sciences solution offering, which carries the tagline "Chase the science that was out of reach" and is named Claude for Life Science Teams.